**One token budget for chats, tasks and Code sessions**

Tokens spent in a chat, in a task or in a Code session all count against a single budget in Claude Desktop on 3P (third-party). The limit is checked ahead of every turn and is also enforced while a turn is in progress. Administrators define this shared budget with two configuration keys, `inferenceMaxTokensPerWindow` and `inferenceTokenWindowHours`.